A tool payload that appears cut short in a hillclimb eval report on Claude Platform, accompanied by a pointer to a trace file, has passed a size threshold. That threshold is 24 KB, and only payloads larger than it are subject to this clipping. The shortening takes place in the embedded data of `report.html`, the HTML file that the hillclimb renderer produces.